**Calling Claude in Amazon Bedrock from Java**

Curators at a regional museum want short exhibit captions drafted by a model, and the collection software they maintain is a Java service already deployed in their AWS account. Claude in Amazon Bedrock serves the Messages API on the `bedrock-mantle` endpoint, and the Java SDK connects to it through a backend class, `BedrockMantleBackend`. Add `anthropic-java` and `anthropic-java-bedrock` (version 3.27.0), then plug the backend into the usual client builder. `BedrockMantleBackend.fromEnv()` finds the region through the default AWS Region provider chain, so setting `AWS_REGION` is enough. The example uses Claude Opus 5.5, whose access criteria appear under Amazon Bedrock model access in the AWS console.

```java
import com.anthropic.bedrock.backends.BedrockMantleBackend;
import com.anthropic.client.AnthropicClient;
import com.anthropic.client.okhttp.AnthropicOkHttpClient;
import com.anthropic.models.messages.Message;
import com.anthropic.models.messages.MessageCreateParams;

void main() {
    AnthropicClient client = AnthropicOkHttpClient.builder()
        .backend(BedrockMantleBackend.fromEnv())
        .build();

    Message message = client.messages().create(
        MessageCreateParams.builder()
            .model("anthropic.claude-opus-5-5")
            .maxTokens(1024)
            .addUserMessage("Hello, Claude")
            .build()
    );
}
```